**How do I let Claude decide for itself when to think, and how do I switch thinking off?**

*I'm new to the Claude Messages API. Some of my prompts are trivial and some are hard, and I'd rather not choose per request.*

Use adaptive thinking. Set the request's `thinking` field as follows, and Claude determines whether a prompt calls for thinking and how much:

```json
{"thinking": {"type": "adaptive"}}
```

Two more fields can sit beside that type: `display` and `block_binding`, the latter being in beta.

For no thinking, send this instead, with nothing else in the object, because `"disabled"` takes no other fields:

```json
{"thinking": {"type": "disabled"}}
```

Support depends on the model. Claude Opus 4.8 accepts both values, Claude Opus 5.6 rejects `"disabled"`, and Claude Haiku 4.5 rejects `"adaptive"`.